**Q: After a user logs in to an MCP server through OAuth, can my Claude Code plugin read the token and reuse it in its own script?**

No. The authentication reference in the plugin-dev toolkit's mcp-integration skill states that the OAuth tokens Claude Code stores for MCP (Model Context Protocol) servers are not accessible to plugins. Claude Code holds them itself. The reference describes three more properties of that storage: the tokens are encrypted at rest, they are refreshed automatically, and they are cleared when the user signs out.